A protocol writer who expects to recruit through social media, local flyers, a national newspaper or patient advocacy groups can describe those channels by type and need not name the particular places where advertisements may run. Writing "national newspaper" without a title would be enough, for instance. This guidance on types of recruitment strategies is given in "Strategies for Recruitment and Retention," Section 5.5 of the NIH/FDA clinical trial protocol template carried in Anthropic's Clinical Trial Protocol skill.